**`bill_to: "self"` in `billing_policy`**

`bill_to: "self"`, set inside a request's `billing_policy`, makes a Claude API request one that your organization pays for. In linked billing (Claude Platform OAuth, beta), it lets you resend a request for a customer whose billing was refused. Send it as your app's operator service account, not with a customer's access token. Requests that include `billing_policy` need the beta header `user-profiles-billing-2026-10-01`. The option is unavailable to an organization that Anthropic has limited to billing customers, since such an organization can't pay for requests itself.